A person who represents the Claude for Financial Advisors project in a public space is held to the same conduct rules as someone commenting on a pull request. Those rules cover every project space, meaning issues, pull requests, discussions and any other communication channel associated with the project, plus public representation of it. This coverage is defined in the "Scope" part of the Code of Conduct in Anthropic's GitHub repository anthropics/claude-for-financial-advisors.